**Overriding the database name after the `?` in the URL**

*For ages we've left the main part of our database URL alone and tacked a different database name on after the question mark. Can that trick stay when we upgrade self-hosted Claude Managed Agents?*

No. The part after the `?` is the URL's query, and the upgraded server starts only if the query doesn't give a different user, password, host, port, or database from the rest of the URL. The release you're coming from makes no difference.

To fix a conflict, keep the query's value and delete the other one. In your case, the database name after the `?` stays and the name in the main part of the URL goes. Check every connection string in your database settings for the same kind of mismatch.